Accountants at Ruben's firm complain that Claude Desktop keeps sending them back to the company login. It began after Ruben typed his own list of requested permissions, `openid profile email`, into the sign-in configuration.

The cause is the `scopes` attribute of the `inferenceIdpOidc` object in Claude Desktop on third-party (3P), available since version 2.7032.0. It is a space-separated string. When it is unset, the browser sign-in requests `openid profile email offline_access`. In ID-token mode (`bearerTokenType` set to `id_token`, the default), `offline_access` is not added to scopes that an administrator sets, so without it users sign in again each time the token expires.

Ruben can unset `scopes`, or include the missing scope himself:

```json
{
  "inferenceIdpOidc": {
    "clientId": "<client-id>",
    "issuer": "https://<issuer>",
    "scopes": "openid profile email offline_access"
  }
}
```